A user who wants Claude to locate a note through Claude Desktop's local Microsoft 365 connector should give the notebook, section, title, or date, because Claude identifies OneNote pages by those details. A phrase from the body can't be searched for, as OneNote offers no page-text search. If every page is refused, check whether the connector's entry contains a `sensitivityLabels` list, which shuts out all OneNote pages. In deployments with `azureCloud` set to `us-gov-high` or `us-gov-dod`, OneNote is unavailable altogether.